An hour into a long debugging conversation in Claude Code, Hana installs a plugin, which is a packaged bundle of components such as skills and hooks. She wonders whether it works right away or whether she has to do something else first.

The short summary that Claude Code prints after the install answers her. It says one of two things. Either the plugin is already active in this session, or the summary mentions `/reload-plugins`, and Claude Code runs that reload for her. In both cases she normally has nothing to type.

There is one case in which Hana has to act. The reload may warn that her next message would re-read the whole conversation. If she sees that warning and wants the plugin active anyway, she runs:

```
/reload-plugins --force
```